**Q: I have to justify to my manager why we should split documents up before sending them to Claude. What do we gain?**

Splitting documents into chunks and sending only the relevant ones is the approach behind Retrieval Augmented Generation (RAG), and it has four benefits you can cite:

- **Focus:** Claude can concentrate on only the most relevant content for each question.
- **Scale:** the approach extends to very large documents, such as an 800-page financial report.
- **Breadth:** it works with multiple documents, not just one.
- **Cost and speed:** the prompts are smaller, so they cost less and run faster.

Your manager should also hear the other side. RAG needs a preprocessing step to split the documents and a search mechanism to find relevant chunks, which is more upfront engineering than including entire documents in prompts.